### Isolating batch traffic for one model, hour by hour

*Our org mixes batch jobs with other traffic. How would I see only the batch tokens for `claude-opus-5-6`, per hour, across one day?*

Bound the window to that day, set `bucket_width=1h`, and filter with `models[]` and `service_tiers[]`. This cURL request to the usage endpoint of the legacy Usage and Cost API covers January 15, 2025, and also narrows to the `0-200k` context window:

```bash
curl "https://api.anthropic.com/v1/organizations/usage_report/messages?\
starting_at=2025-01-15T00:00:00Z&\
ending_at=2025-01-15T23:59:59Z&\
models[]=claude-opus-5-6&\
service_tiers[]=batch&\
context_window[]=0-200k&\
bucket_width=1h" \
  -H "anthropic-version: 2026-10-21" \
  -H "x-api-key: $ANTHROPIC_ADMIN_KEY"
```

One day of hourly data is 24 buckets, which matches the default limit for `1h`. You need Admin API credentials for a Claude Console organization to make the call.